When a store operator asks for a new campaign or a revised product listing, what appears first is a preview card, and nothing is written to the store until a person gives approval away from the chat. Proposed promotions, inventory actions, and price changes are handled identically. Behind every card is a record with a server-generated ID, known as a staged change, which is how the merchant agent in the open-source Claude for commerce blueprint proposes all of its writes.